A home-inspection company turns inspectors' field notes into finished reports with Claude Managed Agents, the hosted service where Anthropic runs the agent loop and each run is a session. The developer's worker keeps a short list of reasons that count as "finished" and quits only when a pause matches one of them. When a pause arrives with a reason missing from the list, the worker keeps waiting.

The check works better inverted. When `session.status_idle` arrives, the code reads its `stop_reason`. Exactly one value, `requires_action`, keeps the loop going, and every other value ends it. The idle event by itself decides nothing.

Leaving the loop does not always mean the report is done. The `budget_reached` reason also ends the loop but is not terminal, and only changing or removing the budget resumes that session. The loop has one more exit, `session.status_terminated`.